**Our harness runs an extra "review" stage after every task, and the prompt says "use a subagent to verify." It helped on older models. Is it still earning its tokens on Claude Opus 5?**

Take both out. Claude Opus 5 checks its work unprompted, so an explicit demand for verification stacks on top of that and produces over-verification. Lines such as "use a subagent to verify" and "include a final verification step for any non-trivial task" fall into this group, and so does legacy scaffolding in the harness (the code that runs the agent loop) that bolts on separate verification steps. Deleting them cuts wasted tokens, and quality does not drop.